**Q: My mod isn't loading in Claude Code on my work laptop. How can I tell whether company policy blocked it?**

Check the debug log and `/plugin`. When the `allowManagedModsOnly` option of the built-in `sec-default` plugin keeps a mod out, the debug log has one line naming the option:

```
mods are limited to your organization's by policy (allowManagedModsOnly); <plugin> was not loaded
```

In `/plugin`, the CLI's own line names the plugin responsible:

```
hooks module left out by cc-plugin-sec-default
```

That second line also appears on screen where the session hot-reloads the mod's folder or the mod was running. A plain `-p` run has both lines in the debug log alone, and the mod is still not loaded.